**What `rerank_results` shows Claude**

`rerank_results(query, results, k=5)` is the Python reranking function in the Claude Cookbook's "Retrieval augmented generation" guide (July 2, 2024). Its prompt gives Claude the query and, for each retrieved document, only the summary. Every summary is prefixed with its index number in square brackets, and blank lines separate the entries.

```python
summaries = []
for i, result in enumerate(results):
    summary = f"[{i}] Document Summary: {result['metadata']['summary']}"
    summaries.append(summary)
joined_summaries = "\n\n".join(summaries)
```

The prompt then places `joined_summaries` between `<documents>` and `</documents>` tags.